Safety Cases and Transcripts stored in your own bucket are encrypted by the bucket's key alone. This holds for a Claude Platform workspace that uses customer-owned storage together with a customer-managed key (CMEK), the separate key from your key management service that you attach to the workspace. The CMEK isn't applied to these two types in the bucket. Sealed Safety Data differs, because it is encrypted under the CMEK and again under the bucket's key.